**Error when setting `fallbacks` on a client with the fallback middleware**

*One Python client, middleware installed. One call also passes `fallbacks`. It raises. Why?*

The two conflict. Client-side fallback, the beta SDK middleware that retries refused Messages API requests on models you list, raises an error for any request that sets the `fallbacks` parameter. The middleware is set once on the client and covers every request that client sends, so send those requests from a second client with no middleware:

```python
from anthropic import Anthropic, BetaRefusalFallbackMiddleware

fallback_client = Anthropic(
    middleware=[BetaRefusalFallbackMiddleware([{"model": "claude-opus-4-8"}])],
)
plain_client = Anthropic()  # use for requests that set `fallbacks`
```

Calls that set `fallbacks` go through `plain_client`, and calls that should get the SDK's retry go through `fallback_client`.